A language-learning flashcard company has a Python backend and a TypeScript admin tool. Each contains a wrapper that picks a special beta call whenever a long, repeated prompt should be reused, and an ordinary call otherwise.

Both wrappers can go. Prompt caching, which lets the Claude API resume from an already processed prompt prefix, is available on `client.messages` in Anthropic's Python and TypeScript SDKs with no beta prefix. The beta forms are outdated and should be replaced.

```python
# Python, outdated
client.beta.prompt_caching.messages.create(**params)
# Python, current
client.messages.create(**params)
```

```typescript
// TypeScript, outdated
client.beta.promptCaching.messages.create(/* ... */);
// TypeScript, current
client.messages.create(/* ... */);
```

Caching is requested through the request's contents: add `"cache_control": {"type": "ephemeral"}` at the top level, or put `cache_control` on individual content blocks.